A district technology coordinator is reviewing the tool her science teachers use to split one lesson into easier and harder versions, and she wants to read the teaching rules behind it herself. They are in Anthropic's GitHub repository anthropics/k12-teacher-skills, which holds the agent skills included with Claude for Teachers. The skill in question is `k12-lesson-differentiation`, which adapts an existing lesson into below, at and above proficiency-level versions. When the subject is science, the skill loads this reference file on science differentiation pedagogy:

```
plugin/skills/k12-lesson-differentiation/references/science.md
```

The file sets eight differentiation rules, and its instruction to Claude is to "Apply all eight rules to every differentiated lesson." The first three are R1 on output structure, R2 on three-dimensional scope preservation, and R3 on teaching up through the Observation → Representation → Explanation progression.